The next-steps plugin hands its suggestions to the prompt box through two different calls. `$.prompt.fill` runs when the user presses a suggestion, and it writes that prompt into the box as a draft. `$.prompt.suggest` receives only the top suggestion, the one that shows in the box as dim ghost text and is accepted with Tab. Neither path submits the prompt; the user presses Enter.